**Q: I assumed the plan Claude proposes in Claude Science is take-it-or-leave-it. One step is wrong for my experiment. Do I have to start a new chat?**

No. Accepting a plan as written is only one of three responses Claude Science gives you:

- **Approve it**, which lets Claude begin the work.
- **Describe the change**, telling Claude in the chat what should be different.
- **Edit the plan yourself**, changing the step directly.

For your single bad step, either say something like "replace step three with a different normalization method," or rewrite that step by hand. A plan is what Claude may show you before long work or when a decision is yours, and approving it is what lets Claude start.